The Popcorn plugin for Claude follows a set sequence for outgoing calls. First the user tells Claude whom to call and what they need. The user then approves the plan, and the user's Popcorn Assistant, which is Popcorn's calling assistant, makes the call either from the user's own number or from a secret line. When the call is done, the user receives a summary.